Three custom tool calls can be open at once in a Claude Managed Agents session (beta): say one slow build, one quick lookup and one call waiting on a person's approval. A client that answers them one after another makes the quick lookup wait behind whatever came first. To answer pending calls side by side in TypeScript, build on the reference custom tool loop, the client pattern that also reconnects, restarts and retries failed sends. It runs on `@anthropic-ai/sdk` version 1.19.0 or newer.